**Q: How many tools come with the Egnyte MCP server in the Claude marketplace, and which ones find and pull files?**

The Claude marketplace listing for Egnyte shows 24 tools. Six of them cover search and retrieval:

- `search`
- `advanced_search`
- `fetch`
- `get_file_content`
- `list_filesystem_by_path`
- `get_download_url`

Note that `search` and `advanced_search` are two separate entries, as are `fetch` and `get_file_content`. The other 18 tools deal with questions and summaries, agents, uploads, folders, metadata, projects, links and comments. All 24 belong to the Egnyte MCP server, which the listing says wraps Egnyte's public APIs.